# Worked example: catching up on a channel with Claude Tag

Priya joins #data-eng in Slack, taking over from a teammate who worked with Claude Tag there for months. Claude Tag's memory belongs to the channel and isn't organized by person, so the notes saved during her teammate's time are still the channel's notes.

She starts by asking for the list of saved entries:

```text
@Claude what do you remember about this channel?
```

One entry names her former teammate as owner of the pipeline repository. Priya tells Claude to update it. She needs no special role for this, because anyone in a channel can save, read, and correct its memory by talking to Claude there. An Owner in the Claude organization has a further option, which is to view, edit, or delete the memory files of the workspace and its channels. Following the correction, she adds "Update your memory for this channel so this doesn't happen again," which makes the fix a standing one.

Next she wants the background on a schema change. Claude can list earlier sessions in the channel and read their transcripts, but it can't run a full-text search across them. Priya therefore names a topic and a timeframe:

```text
@Claude look back at last month's sessions about the schema change and summarize what was decided.
```

The outdated owner suggests that other entries have aged too, since notes written weeks ago can describe a repository, owner, or convention that no longer exists. She asks Claude to review its memory and drop whatever no longer applies, then sets up a routine that repeats the review on a weekly schedule.